**Links to chats and tasks found by the search**

Links to search results are available in Claude Desktop on third-party (3P) from version 20.10192.0. After Claude's search of the user's other sessions on the device finds a chat or task, the user can ask Claude for a link to it. Clicking the link opens that chat or task in Claude Desktop.